**Q: What do the Format and Auth columns mean in the reg-feed-watcher catalog? And the warning symbol?**

In the Regulatory Source Catalog used by the regulatory-legal plugin's reg-feed-watcher skill (Anthropic's claude-for-legal repository), Format describes what a feed returns. A JSON API is structured and rated best. RSS/Atom is semi-structured and rated good. An HTML page needs scraping or change detection, and an email-only feed requires a Gmail or Outlook MCP.

Auth tells you what access costs. None means open, Key means an API key that is free but requires registration, and Paid means a subscription.

The ⚠️ mark flags entries that users or regulators have reported as unreliable or discontinued. Verify those before you configure them.